The `sandbox/` directory of Anthropic's openshell-policy quickstart defines the image in which Claude Managed Agents sessions run their tools. It is the image from the neighbouring `../openshell` demo with one addition: NVIDIA OpenShell's policy advisor guide, kept in `openshell-skills/` and licensed under Apache-2.0. The guide tells the agent how to propose a rule.